A person typing a question leaves a few seconds in which an application built on the Claude API would otherwise be idle. Those seconds can be spent loading the conversation's large context into the prompt cache, which shortens the wait for the first token of the reply once the question arrives. That wait is called time-to-first-token, or TTFT. The Claude Cookbook recipe of May 15, 2025 names this use of typing time speculative prompt caching.